**Scopes in the Zoom Docs API**

Scope names in the Zoom Docs API are defined per operation, and they are frequently granular, according to the Zoom Docs reference in the Zoom plugin from Anthropic's knowledge-work-plugins repository. A scope is a named permission that an API call requires. The reference's endpoint tables give each operation's method, path, summary and operation ID, and for scopes it tells developers to "Check the API Hub operation page for the exact scopes before implementation."